Creating the Google Cloud bucket for Enterprise Frontier Safeguards (beta) customer-owned storage first calls for authentication and three enabled services, shown here for an example project:

```bash
gcloud auth login
gcloud auth application-default login
gcloud services enable storage.googleapis.com --project acme-claude-storage
gcloud services enable cloudkms.googleapis.com --project acme-claude-storage
gcloud services enable iam.googleapis.com --project acme-claude-storage
```

Terraform then needs `project_id`, `project_number`, `organization_id`, `bucket_name`, and `region`. Run these commands in the folder holding `customer-bucket-setup-gcs.tf`, the setup file from the Claude Console, whose dialog shows both with your values:

```bash
terraform init
terraform apply \
  -var "project_id=acme-claude-storage" \
  -var "project_number=123456789012" \
  -var "organization_id=8a3f2c1e-5b7d-4e9a-a1c6-2f4e8d0b7c35" \
  -var "bucket_name=acme-claude-retention" \
  -var "region=us-east5"
```